# Design note: switching credentials in the Anthropic C# SDK v13

**Context.** Our application calls the Claude API under several credentials. The C# SDK v13, which targets API version `2026-10-21`, allows a client one of `ApiKey`, `AuthToken` or `ClientOptions.Credentials`. Code like the first line below now throws an `ArgumentException`:

```csharp
// Throws in v13
AnthropicClient client = new() { ApiKey = apiKey, AuthToken = token };

// Valid
AnthropicClient client = new() { AuthToken = token };
```

**Copies of an existing client.** We use `WithOptions`, which copies a client through a modifier. Any credential set in the modifier takes the place of the original, of whatever kind. Setting `AuthToken = token` on a key-based client is sufficient, and the accompanying `ApiKey = null` can go. A modifier that sets no credential yields a copy with the same credential, `BaseUrl` and `ExtraHeaders`, even if it returns a new `ClientOptions`.

**Options that we build ourselves.** Here the order matters. Assign `null` to the old credential first, since `null` isn't counted, and then set the new one.

**Named profiles.** `AnthropicCredentials.Resolve(profile: "name")` gives us that profile's credentials regardless of `ANTHROPIC_API_KEY` or `ANTHROPIC_AUTH_TOKEN`. This matches the general rule that a client with a passed credential reads no credential variable and no profile on disk.

**Cloud platform clients.** `WithOptions` can't rotate these. `AnthropicVertexClient` and the Bedrock, Bedrock Mantle, Foundry, Google Cloud and AWS clients keep the credentials they were built with, and most authenticate through the `Authorization` header. Their v13-dependent releases ignore `ApiKey` and `AuthToken` from `WithOptions`. A second key for `AnthropicAwsClient` means a second client, built with `ApiKey` in `AwsClientOptions`.